**Is adaptive thinking's ZDR eligibility unconditional?**

*A colleague summarized it as "ZDR eligible on everything, no caveats." Accurate? And does HIPAA get the same answer?*

The summary leaves out two conditions. First, adaptive thinking, the Claude feature in which the model decides per request whether and how long to reason, is available on select models rather than all of them. Second, although it is eligible for zero data retention (ZDR), restrictions apply to Covered Models, so check whether the model you call is in that group.

On the other question, adaptive thinking is also eligible for HIPAA readiness. The endpoint that these data handling statuses apply to is `/v1/messages`, the Messages API endpoint.